**Q: How can I tell whether my Claude Code session is in MCP compatibility mode?**

Check the debug log. Compatibility mode is what Claude Code v2.1.323 or later uses for Model Context Protocol (MCP) servers when started with `MCP_SDK_GENERATION=v1`: the earlier handshake plus weaker sign-in checks. Start a session that has an MCP server with debug output going to a file:

```
claude --debug-file /tmp/claude-debug.log
```

Then search `/tmp/claude-debug.log` for the text `mcp runtime arm`. If the session runs in compatibility mode, the matching line ends with `(source: env_v1_compat)`. When you see that ending, remove `MCP_SDK_GENERATION=v1` if your servers work without it, since the mode can expose sign-ins to authorization server mix-up attacks and send credentials unencrypted.